**Comparison: three things a Zoom webhook endpoint must get right**

An endpoint that receives Zoom Webhooks has separate duties when it is being enabled, when it decides whether to trust a request, and when an event arrives for a second time. The webhooks troubleshooting guide in the Zoom plugin for Claude, published in Anthropic's knowledge-work-plugins repository, gives a fix for each.

| Duty | What it works with | What the guide says to do |
|---|---|---|
| URL validation | `endpoint.url_validation` | Implement the response correctly, with plainToken and encryptedToken |
| Replay protection | `x-zm-signature` and `x-zm-request-timestamp` | Validate both headers and reject stale timestamps |
| Idempotency | Event ID or timestamp, plus payload identifiers | Deduplicate events |

URL validation stands apart from the other two because its failure blocks setup. The symptom is that the webhook endpoint cannot be enabled in Zoom Marketplace, and the fix is a correct validation response that carries both tokens.

Replay protection and idempotency both involve timestamps and repeated requests, but they answer different questions. Replay protection concerns whether a request should be accepted at all: the handler checks the signature header and the timestamp header, and refuses the request if the timestamp is stale. Idempotency concerns Zoom's own repeat deliveries. An idempotent handler produces the same outcome whether it sees an event once or several times, and it recognizes a repeat by combining the event ID or timestamp with identifiers found in the payload.